The Parameter Fixation Strategy skill is Skill 4 of scientific-problem-selection in the bio-research plugin, part of Anthropic's knowledge-work-plugins repository on GitHub. It helps scientists decide which project choices to hold fixed and which to leave flexible. Its deliverable is a 2-page Parameter Strategy Document. Page 1, "Current State and Analysis," includes a diagnostic summary of the fixed parameters and the Goldilocks test results, which record over-constrained and under-constrained indicators and a verdict. Page 2 is titled "Strategy and Contingencies."